UKG Bryte, the Claude marketplace plugin for UKG HR and workforce data, operates through each user's own UKG sign-in. Access follows the permissions that the person already holds in UKG, so the plugin shows only records that those permissions allow. An employee and a manager at the same organization may therefore see different information through UKG Bryte, according to what UKG lets each of them view.